Whether an offering memorandum's claims hold up can be tested against the property's own documents, and each unit on a rent roll can be tied out against its lease. A T12 operating statement can have its totals and net operating income (NOI) checked month by month, while a loan can be abstracted into terms, reserves and deadlines. The Claude marketplace listing for CREparser Deal Review offers all four of these tasks.